**Turning on OpenTelemetry API tracing in Claude Platform**

*I've done plenty of OpenTelemetry work, so I expect to install a package and register a tracer provider. Is that how API tracing on Claude Platform starts too?*

No, those steps describe SDK tracing, the other form of OpenTelemetry support on Claude Platform. API tracing starts with adding a destination for the telemetry. There are two routes for adding one: the Admin API, which is Claude Platform's organization management API, or the Console. Use the Admin API if you want to script the setup, and the Console if you would rather do it by hand. Along with adding the destination, you select workspaces for it. In short, API tracing setup consists of a destination plus a workspace selection.